An online marketplace has had an admin credential in its secrets vault for a year, used for managing workspaces. A developer reuses it to fetch the cases that Anthropic sends for review, and the request is refused. She considers waiting for the access to arrive, or trying a key from the company's test organization.

Neither works. On Claude Platform, a Console Admin API key gets access to the Safety Cases API (beta, part of the Compliance API) only if it is created while that API is available to the organization. A key created earlier never gains the access, and a test organization's keys don't get it at all.

The fix is for an organization admin to create a new Console Admin API key once the Safety Cases API is available, then list Safety Cases with it. A 200 response confirms that the key can list them.